# Worked example: finding a former member's Plugins

An engineer has left a team on Claude Enterprise, and colleagues want to reuse a Plugin from that person's personal plugin marketplace. An administrator looks for it with List Plugins (`GET /v1/organizations/plugins`) in the Claude API. This Plugins API endpoint is unavailable to Claude Platform (Claude Console) organizations and to organizations with HIPAA readiness enabled.

**Filter by person.** The `owner_user_id` query parameter limits results to one member's personal marketplaces. It takes a `user_`-prefixed ID, and the ID still works after the member has been removed.

```bash
curl 'https://api.anthropic.com/v1/organizations/plugins?owner_user_id=user_01WxYzAbCdEfGhJkMnPqRsTu' \
    -H 'anthropic-version: 2026-10-21' \
    -H "Authorization: Bearer $ANTHROPIC_API_KEY"
```

**Read the first page.** Suppose it comes back like this:

```json
{ "data": [], "next_page": "page_MjAyNi0wOS0xNlQxNDowNTowOVo" }
```

An empty `data` array does not show that the member had no Plugins. While `next_page` holds a token, a page may contain fewer than `limit` Plugins, including zero. The administrator repeats the call with `page=page_MjAyNi0wOS0xNlQxNDowNTowOVo` added (the `page` parameter allows up to 2048 characters) and continues until `next_page` is null.

**Inspect and download.** Personal-marketplace Plugins appear with the same level of detail as the organization's own, so the administrator can identify the right one from the listing. Its files come from the version archive endpoint. The administrator should know that those downloads can be recorded on the Compliance API activity feed.